# How to Send a First Message Between Zoom App Instances

These steps follow the basic setup in the Zoom plugin's zoom-apps-sdk skill, found in Anthropic's knowledge-work-plugins repository. They let a Zoom App's main client instance and its meeting instance exchange data through the Zoom Apps SDK.

**1. Import and configure the SDK.** The config call lists four capabilities and gives version `'0.16'`.

```javascript
import zoomSdk from '@zoom/appssdk';

await zoomSdk.config({
  capabilities: ['connect', 'postMessage', 'onConnect', 'onMessage'],
  version: '0.16'
});
```

**2. Connect from each side.** Run this line in the main client instance and again in the meeting instance, since both must connect independently.

```javascript
await zoomSdk.connect();
```

**3. Listen for the other instance.** The `onConnect` event fires when the app's other instance connects.

```javascript
zoomSdk.addEventListener('onConnect', (event) => {
  console.log('Other instance connected');
});
```

**4. Send a message.** Messages travel as JSON strings, so the object is passed through `JSON.stringify` and placed in the `payload` field.

```javascript
await zoomSdk.postMessage({
  payload: JSON.stringify({ type: 'greeting', data: 'Hello from this instance!' })
});
```

**5. Receive a message.** The receiving instance registers an `onMessage` listener and turns `event.payload` back into an object with `JSON.parse`.

```javascript
zoomSdk.addEventListener('onMessage', (event) => {
  const message = JSON.parse(event.payload);
  console.log('Received:', message.type, message.data);
});
```

The capability list in step 1 names exactly what the later steps use: the `connect` and `postMessage` methods, and the `onConnect` and `onMessage` events. With these listeners in place, a delivered greeting makes the receiver log its type, `greeting`, followed by the text `Hello from this instance!`.